# Round trips: why tool loops on the Claude API take time

Time to first token (TTFT) is the wait before any response from the model appears. An agent that uses tools pays it repeatedly. In an ordinary tool loop, Claude requests a call, your code executes it, the result joins the conversation, and only then is the model sampled again to choose its next step. Paging through 20 results in sequence therefore costs 20 round trips, each with a TTFT of its own. The model also reads each result completely, even if the task needs nothing but a sum.

Three techniques shrink the number of round trips.

**Prefetching** removes the first one. If your code can predict the opening tool call, it performs the call before the agent loop starts and includes the output in the first user turn. A refund agent, for instance, can begin with the relevant order already loaded.

**Bigger pages** remove some in the middle. A tool that returns twice as many rows per lookup lets a task walk through a long result in fewer lookups.

These two run against another common latency tactic, which is sending fewer tokens per call. They deliberately add input tokens, and what they buy is fewer calls and fewer TTFT waits.

**Programmatic tool calling** changes the shape of the loop. The model writes a single script, and that script issues all the tool calls from a code execution container. No sampling happens between those calls, and the model sees only what the script prints. For the 20-page job, the script fetches the pages and the model reads the total. Starting the container and writing the script add a fixed overhead, so the technique is meant for jobs with many calls or large results.